**Q: Does `/analyze-bond-rv` put its verdict at the top or make me read through tables first?**

The verdict goes at the top. The output format of the `/analyze-bond-rv` command, part of the partner-built LSEG Financial Analytics Plugin, instructs Claude: "Lead with the rich/cheap assessment and supporting evidence. Follow with spread decomposition and scenario tables." So the judgment on whether the bond is rich or cheap, along with the evidence for it, is meant to open the response. The breakdown into G-spread, credit spread and residual comes afterward, together with the tables showing results under the rate shift scenarios.